**Q: I added my server to the MCP Inspector over HTTP. Doesn't the transport decide which version of MCP it speaks?**

No. The MCP Inspector keeps a separate per-server setting called the protocol era, and it is independent of the transport. "Legacy" means MCP as it was before the 2026-07-28 revision, and "modern" means MCP as of that revision. That revision changed the protocol substantially, so the Inspector handles era as a setting in its own right. You can inspect one HTTP URL as a legacy server or as a modern one. Expect several Inspector tabs to differ between the two eras, both in the controls they show and in the traffic they record.